An app built on the Zoom Video SDK for Web may need to know when a person who is sharing their screen moves to a different window or tab. The events reference bundled with the Zoom plugin, a partner-built Claude plugin kept in the anthropics/knowledge-work-plugins GitHub repository, lists the screen share event for this case. The handler receives a payload with a numeric `userId`, and the event is named `share-content-change`.

```javascript
client.on('share-content-change', (payload) => {
  console.log(payload.userId);
});
```